A student writing a live speech project for Windows wonders how much sound her program gets each time new audio comes in. She wants to know whether she can count on a fixed chunk size when planning her processing.

She cannot. The "Raw Audio Capture" example in the Zoom plugin, in Anthropic's knowledge-work-plugins repository, says the buffer size per callback in the Zoom Video SDK for Windows varies. It is typically 640-1280 bytes, which the example equates to 20-40 ms of audio. That range is typical rather than fixed.

Because the size changes, the example's code asks each `AudioRawData` object, the SDK's container for a chunk of PCM audio, for its length and writes that many bytes:

```cpp
char* buffer = data->GetBuffer();
unsigned int length = data->GetBufferLen();
```

`GetBufferLen()` returns the buffer size in bytes for that callback.